**Using `hillclimb` with the drop count**

`hillclimb`, a subcommand of `/claude-api`, supplies the loop for fixing preserved-thinking breaks once the project has an eval. The metric is the drop count. Every round makes one change, measures it, and then keeps or reverts it. Preserved thinking is the Claude API check, on models such as Claude Fable 5.2 and Sonnet 5.5, that drops reasoning or fails a request when earlier turns have been rewritten.